`provider_not_allowed` and `sideload_flags_disabled` are `startup_failure_reason` values in the TypeScript Agent SDK, each naming a managed setting conflict that made Claude Code refuse to start. `provider_not_allowed` means managed settings list the API providers the machine may use, and the session is set up for an unlisted provider or for an endpoint the settings don't pin. It requires Claude Code v2.1.285 or later. `sideload_flags_disabled` means a flag or launch option violates managed `disableSideloadFlags`. It requires TypeScript Agent SDK v0.3.331 or later and Claude Code v2.1.331 or later.